**I'm new to all this, and I'm curious whether the problem-choosing skill in Anthropic's bio-research plugin traces back to a university class. If so, which one?**

It does trace back to a class: BIOE 395, taught at Stanford University. The scientific-problem-selection skill, which helps scientists pitch ideas, troubleshoot projects and work through strategic questions, names the course alongside its foundational reference. That reference is Fischbach and Walsh's 2024 *Cell* paper, "Problem choice and decision trees in science and engineering." Directly after the citation, the skill adds the note "Based on course BIOE 395 taught at Stanford University." You can find the skill in the bio-research plugin of Anthropic's knowledge-work-plugins GitHub repository.